# Choosing a "Mobile app restriction" option for a Claude organization

A Claude organization's "Mobile app restriction" setting has three options. They differ in how they treat Claude for Intune and how they treat Claude's other mobile apps, such as Claude for iOS and Claude for Android.

- **To leave every mobile app unblocked,** choose "No restriction".
- **To keep Claude for Intune but block the others,** choose "Block unmanaged apps". It blocks apps such as Claude for iOS and Claude for Android and leaves Claude for Intune unblocked.
- **To block Claude for Intune as well,** choose "Block all mobile apps".

Changes to this setting show up in the Compliance API activity feed (`GET /v1/compliance/activities`), in the `updates` array of a `ClaudeOrganizationSettingsUpdated` activity. Two boolean update types describe it. `managed_mobile_apps_enabled` covers Claude for Intune, and `public_mobile_apps_enabled` covers the mobile apps other than Claude for Intune. The `current_value` that matches each option is as follows:

| Option | `managed_mobile_apps_enabled` | `public_mobile_apps_enabled` |
|---|---|---|
| "No restriction" | true or null | true or null |
| "Block unmanaged apps" | true or null | false |
| "Block all mobile apps" | false | false |

In both columns only false signals a block, while true and null each mean that the setting does not block those apps. For `managed_mobile_apps_enabled`, a null `previous_value` indicates that the value had never been saved, and that state behaves the same as true.

Claude for Apple Watch is reported under a different update type. The setting that turns it on or off for the organization appears as `claude_for_apple_watch_enabled`, whose `current_value` and `previous_value` are optional booleans that may be null.